**Preparing legal PDFs for Claude**

Data preparation comes before summarization. Anthropic's legal summarization workflow pulls the text out of each PDF, cleans it, and only then hands it to Claude. In Python, the `pypdf` library does the extraction:

```python
from io import BytesIO
import re

import pypdf
import requests


def get_llm_text(pdf_file):
    reader = pypdf.PdfReader(pdf_file)
    text = "\n".join([page.extract_text() for page in reader.pages])
    text = re.sub(r"\n\s*\d+\s*\n", "\n", text)
    text = re.sub(r"\s+", " ", text)
    return text


url = "https://raw.githubusercontent.com/anthropics/claude-cookbooks/main/capabilities/summarization/data/Sample Sublease Agreement.pdf"
url = url.replace(" ", "%20")
response = requests.get(url)
pdf_file = BytesIO(response.content)
document_text = get_llm_text(pdf_file)
```

`requests.get(url)` downloads the file, and `BytesIO(response.content)` lets the reader load it from memory. The pages are joined with newlines. The first regular expression removes page numbers, and the second collapses each run of whitespace into one space.

Anthropic's examples for other languages use these extraction libraries:

| Language | Library |
| --- | --- |
| Python | `pypdf` |
| TypeScript | `pdf-parse` |
| C# | `PdfPig` |
| Go | `github.com/ledongthuc/pdf` |
| Java | `org.apache.pdfbox:pdfbox` |
| PHP | `smalot/pdfparser` |
| Ruby | `pdf-reader` |
| Rust | `pdf-extract` |

The cleaned string is what goes into the summarization prompt. In Anthropic's example prompt, it sits at the very end, after the list of details to extract and the formatting instructions.